# Decision guide: which field shows the "before" and "after"?

Activities in the Compliance API feed (`GET /v1/compliance/activities`) describe the state on either side of a change in different ways. The right field depends on the activity type.

| You are looking at | Activity type | Before and after information |
|---|---|---|
| A user's synced private Claude Code memory | `claude_code_user_memory_updated` | `previous_checksum`, `new_checksum` |
| A user's synced Claude Code settings | `claude_code_user_settings_updated` | `previous_checksum`, `new_checksum` |
| A user's Claude Code plugin selections | `claude_code_user_plugins_updated` | `previous_value`, `new_value` |
| A user's Claude Code plugin marketplace selections | `claude_code_user_marketplaces_updated` | None from `previous_value` or `new_value` |
| The organization's Claude Desktop deployment configuration | `claude_desktop_deployment_configuration_updated` | Host names of changed endpoint settings |

**For memory or settings**, read the checksums. `new_checksum` is the checksum of the synced data after the change and `previous_checksum` is the one before it. The latter is null if the store did not exist.

**For plugins**, the pair reports the targeted plugin's enabled state when a single plugin's state changed. Expect a null `previous_value` if the plugin did not previously exist or if multiple plugins changed.

**For marketplaces**, do not rely on the pair. The fields share their names with the plugin fields, but on this type both are withdrawn and never populated.

**For the Claude Desktop deployment configuration**, which sets the inference provider and desktop policies for members' desktop apps, the activity leaves the configuration content out. It gives the provider, status and version that resulted from the update. It identifies the endpoint settings that changed, with the host names they pointed at before and after. It also identifies the changed settings that run or read something on members' machines, and the changed non-URL provider, project, account or client settings.